A municipal recycling app answers "which bin?" questions with Claude from Azure Functions. Its developer has decoded a sample token and is choosing which fields Anthropic should check.

Under Workload Identity Federation with Microsoft Entra ID, a federation rule matches token claims before issuing a Claude API access token. These v2.0 claims matter:

```json
{
  "aud": "<APP_ID>",
  "oid": "9f8e7d6c-1a2b-3c4d-5e6f-...",
  "azp": "<IDENTITY_CLIENT_ID>"
}
```

`aud` is always checked. The rule's `audience` field must equal it exactly; the value is the client ID GUID of the audience app registration. `oid`, the managed identity's object ID, is the default match and authorizes that one identity, which suits this app.

`azp` holds the calling identity's client ID and is used to authorize every workload sharing one app registration. A managed identity's `azp` is unique to it, so matching it here would be equivalent to matching `oid`.